To check how quickly a request now becomes a spec with Claude, a team reads two Git timestamps for one change: when intent.md (the request) was committed and when spec.md (the requirements and design spec) was committed. The gap between them is set against what the former requirements-plus-design cycle took. Claude Academy's AI-native SDLC playbook uses this gap as the leading indicator of its requirements and design play.